Sign-in connections in the Sign in with Claude beta are created by Anthropic under one condition: the user signs in and approves offline access, the permission that lets an OAuth app keep its access. The connection, which records the lasting link between the app and the user's Claude account, then owns the tokens issued at that sign-in along with the tokens from every refresh. If the sign-in doesn't include offline access, Anthropic makes no connection.